**Turning off nested subagents in Claude Code**

A depth of 3 became the default limit for nested subagents (subagents spawned by other subagents) in Claude Code 2.1.219, up from 1. The earlier limit came from 2.1.217, where nested spawning was switched off unless a user opted into deeper nesting. Someone on 2.1.219 who wants the older behavior, with no nesting at all, sets the spawn depth back to 1. The variable that allowed deeper nesting in 2.1.217 is the same one that disables it in 2.1.219: `CLAUDE_CODE_MAX_SUBAGENT_SPAWN_DEPTH=1`.